A district math coach supports teachers across several grades. The second-grade team wants pictures for counting and grouping, the middle school team wants graphs for plotting points, and everyone needs handouts. Before suggesting one tool to all of them, she wants to know which jobs it is meant to cover.

Coteach, a plugin that helps K-12 math educators create diagrams directly in Claude, states its uses in its Claude marketplace listing. According to that listing, Coteach is useful for lesson planning, worksheets, practice problems and visual scaffolds, which are pictures that support a student's understanding. The scaffolds that it names as examples are number lines, tape diagrams, arrays, area models, coordinate planes and fraction models. The coach can match arrays and number lines to the younger grades' request and coordinate planes to the graphing request. Teachers describe the visual in plain language to get it.